**Crossword hints without deliberation**

Players of a crossword game, whose backend is written in C#, tap a button and expect a one-line hint. The developer ran Claude Sonnet 5.5 with thinking off and wants the same arrangement on Claude Sonnet 5.6.

That arrangement is gone. Thinking can't be disabled on Claude Sonnet 5.6, which runs every request with adaptive thinking. A request gets adaptive thinking in either of two ways. It can omit the `thinking` field, which is spelled `Thinking` in the C# and Go SDKs, or it can send this value:

```text
thinking: {"type": "adaptive"}
```

For code that used to run with thinking off, the path is adaptive thinking at `low` effort. The level has to be set on purpose, because Claude Sonnet 5.6 defaults to `medium` effort.